Editing a system prompt in Claude Managed Agents (beta) does not overwrite what was there before. The earlier configuration is immutable, so an update that changes the agent is recorded as a new version. A session that was created before the edit is pinned to the version it got at creation time. Both behaviors follow from what an agent is on this platform: a persisted, versioned config.